"Modernizing Legacy Code with Claude Code," an on-demand webinar from Anthropic, names two of the projects in its live demos. One is a migration from COBOL to Java, which moves code from one language to another. The other is a version upgrade from Java 8 to Java 17 on a codebase of roughly 500,000 lines. In both, Claude Code works on real codebases.